**What changes when attribution is on**

*If I flip on "Allow attribution to individual users" for smart reports in Claude Enterprise, my understanding is that everyone's name gets printed throughout the reports. Correct?*

That isn't how it behaves. With the toggle on, drilldowns, the session details you open from a smart report's charts, continue to show "User" by default. What's added is a control inside the report that the person viewing it can use to reveal member names and session IDs. Using it leaves a record, because each reveal is logged. Personal conversations are an exception, as they don't include individual sessions or names. Revealed names shouldn't feed performance evaluations or employment decisions, which smart reports aren't designed for.